AWS account `804820989669` is the Anthropic account that accesses your bucket under customer-owned storage for Enterprise Frontier Safeguards (beta), which keeps a Claude workspace's Sealed Safety Data in your own Amazon S3 bucket. You create IAM roles in your AWS account during setup. Anthropic assumes those roles from `804820989669`, then works in Amazon S3 and AWS KMS as those roles.